The repository's **Steward** setting can keep Claude Code's PR Steward off a bot's github.com pull request even when the bot is listed in the `steward:` block of `.claude/skills/steward/SKILL.md`. If the setting is **Manual**, ask an Owner of your Claude organization to set it to **On**, then comment `@claude steward` from an account with write access. Be aware that **On** also starts PR Steward on people's eligible pull requests.